**Q: I've got a result I don't fully trust. What methods does the Data Analyst plugin suggest for confirming it independently?**

Anthropic's Data Analyst plugin includes the `/validate-data` skill, which reviews an analysis before sharing. It gives five cross-validation techniques, which are ways of confirming a result from another angle:

1. Calculate the same metric two different ways and verify that the results match.
2. Spot-check individual records by picking a few specific entities and tracing their data manually.
3. Compare to known benchmarks, such as published dashboards, finance reports or prior analyses.
4. Reverse engineer the result, for example by checking that per-user revenue times user count approximately equals total revenue.
5. Run boundary checks by filtering to a single day, user or category and seeing whether the results are sensible.